What would a "nightmare scenario" competitive move look like? Claude considers that question alongside heavy competitor investment, moves that could disrupt the team's position, and the team's greatest vulnerabilities. On the upside, it looks for poorly served customer requests, exploitable gaps in rival offerings, rival bets the team disagrees with, and favorable market shifts. The risk questions make up Threats and the upside questions make up Opportunities in the competitive-brief skill of the product-management plugin in anthropics/knowledge-work-plugins.